**The Marketplaces view in `/plugin`: turning on auto-update**

The **Marketplaces** view of Claude Code's `/plugin` command is where an individual user enables background auto-update, the unattended refresh of marketplaces and installed plugins after a session starts. In a session, the user runs:

```text
/plugin
```

The user then goes to **Marketplaces**, selects the marketplace, and turns on auto-update. A marketplace that you host has auto-update off by default, so when no admin has set it, each user takes these steps separately.